`anyOf` is the standard JSON Schema construct that replaces `nullable` in structured output and strict tool schemas for Claude Sonnet 5.6. List the original schema first and a null type second, as in this nullable string:

```json
{ "anyOf": [{ "type": "string" }, { "type": "null" }] }
```

Most other keywords that aren't part of JSON Schema also return a 400 error on this model and should be removed. Note that changing a tool's schema during a running conversation counts as an edit to earlier turns.